The Compliance API's remote session list learned to return only recently active sessions on December 3, 2026. A request sets `order_by=updated_at` and adds a lower time bound, given in either `updated_at.gte` or `updated_at.gt`. The result is limited to sessions with activity since that time, which suits a client that polls for new activity.

```
order_by=updated_at
updated_at.gte=<time>
```